**`predefined_agents` lists don't follow updates to the agents they name**

In Claude Managed Agents (beta), `predefined_agents` is a list inside the `subagents` or `workflows` setting of an agent's `multiagent` block, and it references other agents. Updating one of those referenced agents doesn't change the agent that lists it. The listing agent keeps referencing the same version as before. To delegate to the new version, update the listing agent so that its list references that new version.